**`updated_at` on a Compliance API local session**

`updated_at` holds the timestamp of a local session's last retained inference call in the Claude Compliance API, in RFC 3339 format and UTC. It is always at or after `created_at`, the timestamp of the first retained call. Retention removes only the oldest calls, so when a session spans the child organization's retention boundary, `updated_at` is unaffected until the entire session has aged out, unlike `created_at`.